**Q: My spreadsheet has both punch times and a totals column. I believe payroll-prep recalculates from the punches anyway instead of trusting my totals. Correct?**

Correct. For an uploaded timesheet that is already totaled, the payroll-prep skill in Anthropic's Small Business plugin tells Claude to still recompute hours from the punches, meaning the time-in and time-out entries, whenever they exist. The approach changes if a sheet has only totals. Claude then uses those totals and says so, because the anomaly checks that depend on punch times will not run, and the skill holds that the owner should know which safety nets are off.